**Pairing session transcript: isolating one app inside an organization's Claude bill**

*Two engineers are reading the Usage and Cost Analytics API, which reports Claude token usage and cost.*

**Ines:** The report shows three models. Our summarizer only calls one.

**Tobias:** You ran it unfiltered, so you're seeing the entire organization, Claude Code and Console use included. Unexpected models are one warning sign. A total at an implausible order of magnitude is the other.

**Ines:** How do I get down to our service?

**Tobias:** Reconcile against an estimate from our code, then narrow `/v1/organizations/analytics/usage` and `/v1/organizations/analytics/cost` alike. The filters are `products[]`, `api_key_ids[]` and `workspace_ids[]`.

**Ines:** We use Messages and batches, so `messages_api` and `message_batches_api`. The third value, `managed_agents_api`, isn't us.

**Tobias:** Right, but keep your unfiltered number. That filter discards rows without any product, along with traffic attributed to a different one. The gap between the two totals tells you what got left out.

**Ines:** Next I filter by our key. Except the search team uses the same key.

**Tobias:** Then the report mixes their requests with ours. We couldn't say what the summarizer spends, and after we cut over to a cheaper setup we couldn't credit it with the savings either.

**Ines:** So we ask for a separate key.

**Tobias:** Or a separate workspace. Either is the prerequisite for measuring the project. We decide what to optimize from the summarizer's own spend, not from the organization's blend.